A security analyst wants to see for herself that Claude cannot drop files into a developer's home directory after the company's new restrictions go live. Reading the policy file is not enough for her.

Claude Code's Bash sandboxing, which has the operating system limit where Claude's shell commands can write, can be tested with one harmless command. In a terminal she opens a project folder that is not the home folder and starts Claude Code:

```bash
claude --permission-mode manual
```

She asks Claude to run the following command and approves it:

```bash
touch ~/sandbox-probe
```

With the sandbox working, the write outside the project fails. The error depends on the platform: Linux and WSL2 report `Read-only file system`, while macOS reports `Operation not permitted`. She repeats the test on one computer per platform.